**Q: Memory tool commands in Claude's beta Messages API: how many, and what are they?**

There are six. The type `BetaMemoryTool20250818Command` is a union of six command objects, and the `command` field of each object identifies which one it is:

- `"view"` views a directory or file.
- `"create"` creates a file with given content.
- `"str_replace"` replaces text in a file.
- `"insert"` inserts text at a line number.
- `"delete"` deletes a file or directory.
- `"rename"` gives a file or directory a new path.

Each has its own type, named on one pattern: `BetaMemoryTool20250818ViewCommand`, `BetaMemoryTool20250818CreateCommand`, `BetaMemoryTool20250818StrReplaceCommand`, `BetaMemoryTool20250818InsertCommand`, `BetaMemoryTool20250818DeleteCommand` and `BetaMemoryTool20250818RenameCommand`. Code that handles these commands can branch on the value of `command`.